One file-security check can cover several related tools without being registered once per tool. In the Claude Agent SDK, join the exact tool names with pipes and use the string as the hook's matcher. For the file modification tools Write, Edit and NotebookEdit, that gives `Write|Edit|NotebookEdit`, known as a multi-tool matcher. This TypeScript example applies it before tool calls, with `fileSecurityHook` standing in for your own callback:

```typescript
const options = {
  hooks: {
    PreToolUse: [
      { matcher: "Write|Edit|NotebookEdit", hooks: [fileSecurityHook] }
    ]
  }
};
```